The setup script that Tomás maintains for new laptops installs a Claude Code plugin, and it passes `-y` so nobody has to answer a prompt. He would prefer that the script approve only the specific command he has already read.

Claude Code 2.1.271 (September 14, 2026) added `--accept-command <sha256>` as an alternative to `-y`. It accepts exactly the command that a previous `--json` run displayed, and it works on both `claude plugin install` and `claude plugin update`.

The process has two steps. Tomás first runs `claude plugin install` with `--json` and reads the command it displays. In the script, he then replaces `-y` with the new flag and its SHA-256 value:

```
--accept-command <sha256>
```

His update job can follow the same pattern with `claude plugin update`, again starting from a `--json` run.